**Q: How do I send several SQL statements in one Snowflake SQL API v2 call and get each result back?**

Separate the statements with `;` and set the session parameter `MULTI_STATEMENT_COUNT` to the number of statements, or to `"0"` to allow any number. Its default is `"1"`. As the snowflake-api skill in Anthropic's claude-tag-plugins repository describes it, the `200` or `202` response carries a parent `statementHandle` plus a `statementHandles[]` array of child handles:

```json
{
  "statementHandle": "01b2...",
  "statementHandles": ["01b2-child1", "01b2-child2"]
}
```

Poll and fetch each child separately with `GET /api/v2/statements/{handle}`. A `GET` on the parent handle reports per-child status but returns no data.